From a phone or from claude.ai, a Claude Cowork cloud task can reach local files, use a browser, or operate the computer, provided that Claude Desktop is open on the user's machine. With the app closed, local file access, computer use, and the built-in browser aren't available. The browser option that can still work without the desktop app running is Claude in Chrome.